The SPIRE-side checklist for Anthropic's Workload Identity Federation has three items, for a deployment where SPIRE and its OIDC Discovery Provider are already running:

- The `jwt_issuer` server setting matches the discovery URL.
- The workload that calls the Claude API has a registration entry.
- That workload has a way to fetch a JWT-SVID, its signed SPIFFE identity token, with the Anthropic audience `https://api.anthropic.com`.